**Why some Claude usage is missing from spend grouped by tag**

Usage of the Claude API, Claude in Chrome, Claude in Slack, or Claude Code on the web isn't included when a Claude Enterprise organization groups its spend by charge code or client-matter number. According to Anthropic's changelog of November 6, 2026, these are among the products left outside the beta feature that does this grouping, project tags. Claude Code in the terminal or on desktop differs from the web version: it is covered once the project ID is added to `settings.json` as `attributionProject`.